**Code review: the credential points at the staging subdomain**

A pull request adds a ticketing agent built on Claude Managed Agents (beta) with the Python SDK. The agent declares one Model Context Protocol (MCP) server, and the session attaches a vault, which is a preregistered collection of credentials.

```python
agent = client.beta.agents.create(
    name="Ticket Assistant",
    model="claude-opus-5-6",
    mcp_servers=[
        {"type": "url", "name": "tickets", "url": "https://mcp.example.com/tickets"},
    ],
    tools=[{"type": "mcp_toolset", "mcp_server_name": "tickets"}],
)

session = client.beta.sessions.create(
    agent=agent.id,
    environment_id=environment.id,
    vault_ids=[vault.id],
)
```

The author notes that the vault holds one credential, whose `mcp_server_url` is `https://staging.mcp.example.com/tickets/`.

**Reviewer:** The session call is correct: agent ID, environment ID and `vault_ids`. The credential is the problem. Managed Agents pairs a credential with a server by URL, so `mcp_server_url` has to refer to the same server as the declared `url`.

**Author:** Is it the trailing slash?

**Reviewer:** No. Both URLs are normalized first: scheme and host are lowercased, and default ports and trailing slashes are stripped. The slash disappears, but `staging.` is a different subdomain, and that prevents a match. A different path or a non-default port would prevent one as well.

**Author:** What happens if we merge it anyway?

**Reviewer:** With no matching credential, the connection is attempted unauthenticated. If the ticket server requires authentication, the session emits a `session.error` event of type `mcp_authentication_failed_error`. That type also covers a vault credential that the server rejected and a failed OAuth token refresh, so someone could mistake this for a bad token. Please put a credential for `https://mcp.example.com/tickets` in the vault.

This review assumes the Claude API. On Amazon Bedrock, AgentCore Gateways replace server URLs.